**Does the order of entries affect whether a `fallbacks` list is valid?**

*Requesting Claude Opus 5.6. If I put `claude-opus-4-8` first and `claude-opus-5-5` second, is the second entry judged against what 4.8 allows?*

No. The Claude API compares every entry with the permitted fallback models of the model you originally requested, and the entry before it plays no part. Claude Opus 5.6 permits `claude-opus-5-5`, `claude-opus-5` and `claude-opus-4-8`, so both of your entries pass that check. An earlier entry can't extend the set either: only the requested model's set counts.

Access is the second condition. If you can't access one of the listed models, it is treated as not permitted, even though Claude Opus 5.6 would otherwise allow it.